A creative director worries that an ad assembled from several generated clips will look stitched together, with jumps that viewers notice. The UGC video pipeline document in the QuickDesign skill, hosted in the anthropics/claude-plugins-community repository, claims visual coherence as one of its advantages over text-to-speech and lipsync chains. In its view, angle and framing changes between segments are intentional cinematography: "Cuts feel like director's choice." The voice character, meanwhile, stays one person throughout, because each later Seedance 2.0 reference-to-video segment receives Segment 1's audio through `--reference-audio`. The director can pick between two transition styles. Angle-cut gives segments reference images edited with nano-banana-2. Framing-progression keeps the same source image and gives only the middle segments explicit closer framing. In both, wardrobe, setting and lighting stay fixed.